**Q: API key only, `CLAUDE_CODE_SYNC_SKILLS=1` set, still no claude.ai skills in Claude Code. Why?**

The session has no claude.ai credential. A Claude Code terminal session without one, such as a session with only an API key, doesn't sync skills from claude.ai whether or not `CLAUDE_CODE_SYNC_SKILLS` is set. The same holds for a session that has only `CLAUDE_CODE_OAUTH_TOKEN` and no account in `~/.claude.json`. The variable can't override either case. Terminal syncing is for sessions signed in with a claude.ai account on Claude Code v2.1.273 or later. If you sign in with `/login` during a session, restart Claude Code so that syncing begins.